Beyond credentials, a hand-built HTTP request that calls Claude on the Claude API has to state two things: which API version it uses, and that its content is JSON. The JSON declaration is `content-type: application/json`. The version is a value such as `2026-10-21`, sent on a line of its own:

```
anthropic-version: 2026-10-21
```

Neither may be left out of a direct request, so both `content-type` and `anthropic-version` count as required headers.